**Editing a service account from the shell with the Claude API**

To change a service account (a named non-human identity in your organization) from a terminal, you need its ID and an OAuth access token scoped to `org:admin`, since Admin API keys are refused. The token goes in the `Authorization: Bearer` header, and the fields to change go in the JSON passed to `-d`.

```bash
curl https://api.anthropic.com/v1/organizations/service_accounts/$SERVICE_ACCOUNT_ID \
    -H 'Content-Type: application/json' \
    -H 'anthropic-version: 2026-10-21' \
    -H "Authorization: Bearer $ANTHROPIC_API_KEY" \
    -d '{"organization_role": "developer"}'
```

Here `$ANTHROPIC_API_KEY` holds that OAuth token, and the command calls the beta Update Service Account endpoint.